**Q: A colleague told me the vault archive call on the Claude API fails unless I send `anthropic-workspace-id`. Is that header mandatory, and what other headers does the endpoint define?**

The beta Archive a Vault endpoint (`POST /v1/vaults/{vault_id}/archive`), which archives a vault of agent credentials, marks `anthropic-workspace-id` as optional. It defines three headers, and all three are optional:

- `anthropic-version`, a string.
- `anthropic-beta`, an array of AnthropicBeta values.
- `anthropic-workspace-id`, a string.

Your colleague may have been looking at Claude Platform on AWS, where the example request does include `anthropic-workspace-id: $ANTHROPIC_AWS_WORKSPACE_ID`. The example against `api.anthropic.com` leaves that header out, and the Google Cloud (Anthropic managed) example places the workspace ID in the URL path instead.